A professional development coordinator must run sessions on working with AI for teachers, coaches and central office staff, and he has no budget to buy training material.

Claude for K-12 Academy supplies free AI fluency content for this audience. It includes courses, guides, and classroom workflows, and it is meant for K-12 teachers, coaches, and district teams, the same groups he has to reach. Anthropic updated Claude for K-12 Academy for back-to-school in August 2026, listing it among the new and improved resources for educators that accompanied the August 28, 2026 release of Claude for Teachers to U.S. K-12 schools and districts.